After rewriting part of a demo's chat display over the weekend, a freelance developer has two questions: did anything break, and how much of the code do the checks actually exercise?

He is working on the Browser Use Demo from Anthropic's claude-quickstarts repository, and one command runs every test in its suite:

```bash
pytest tests/
```

His second question is about coverage, the share of the code that the tests execute. Two extra options measure it and write the result as HTML:

```bash
pytest tests/ --cov=browser_tools_api_demo --cov-report=html
# Open htmlcov/index.html to view coverage report
```

The `--cov` option names `browser_tools_api_demo` as the code to measure, and `--cov-report=html` chooses the report format. Once the run finishes, he opens `htmlcov/index.html` to view the report.